`workspace_created_incomplete` is returned by an Admin API workspace create request when the workspace already exists as a result of that request. It comes up in setting up customer-owned storage for Enterprise Frontier Safeguards (EFS, a Claude Platform beta). Don't send the create request again, because a second create makes a second workspace. Follow the response's message, which usually says to update the workspace that `error.details.workspace_id` names. Organizations with Legacy Zero Data Retention (ZDR) that get that message archive the workspace and create a new one instead.